**Q: Porting a Claude client from Java to Rust. Can I carry `.addBeta()` over as it is?**

Only part of the code carries over. The entry point is the same: the Java and Rust SDKs for Claude both reach beta features through a method call, `client.beta()`. The method that adds a beta name is spelled differently.

Your Java code calls `.addBeta()` once per name and chains the calls:

```java
.addBeta("feature1").addBeta("feature2")
```

Rust names the equivalent method `.add_beta()`, which adds one name. To give several names at once in Rust, use `.betas()` with a list:

```rust
.betas(["feature1", "feature2"])
```

Substitute the exact beta names from each feature's documentation for the placeholders. Both SDKs send what you add as the `anthropic-beta` header.